Sometimes a developer wants to demonstrate a tool call to Claude: whether an optional parameter should be sent, what format a value takes, or how a nested object is laid out. The Claude API accepts such demonstrations inside the ordinary entry in `tools`, with no beta header and no switch to beta client methods. The field that carries them is `input_examples`.